To find out whether rewritten tool definitions improve on the old ones, a developer working with the Claude Messages API prepares test questions and labels each with the tool calls Claude should make. The questions stay fixed. They are run against Claude once with the old set of tools and once with the new set, and both runs are scored against the known right answers. This fixed, scored question set is called an eval.